# What a Claude Enterprise custom role contains

A custom role on a Claude Enterprise plan governs members whose role is set to "Custom." The role editor divides its settings among four tabs: Capabilities, Permissions, Connectors, and Models. This passage covers three of them.

**Capabilities** are product features such as chat, Cowork, and web search. An administrator may toggle them one at a time or use the Capability access option to grant them in bulk. The two bulk choices differ in release stage. "All capabilities" extends to features in beta and research preview, whereas "All generally available" covers every generally available capability.

**Permissions** open administrative areas, such as billing or privacy, to members who are not Owners. Each admin setting takes one of three levels. No access hides the area from the member's organization settings, Can view shows it read-only, and Can manage lets the member manage it. Analytics is an exception: it has no Can manage level, and its Can view level isn't read-only.

**Models** determines which models the role can use. The administrator may additionally cap the effort level for each model with a maximum, and may name a default model and a default effort level for the role. All three of these additions are optional.

Because a member can hold several roles through different groups, one role's editor may not show that member's full access. The "View effective role" modal lists the member's assigned roles and the combined result. Its Permissions tab gives each admin area's effective level (No access, Can view, or Can manage) along with the role responsible, and its Capabilities tab marks each capability "Granted by [role name]."